**Writing my first Python script for Claude Platform on AWS. What credentials does it need, and do I use the usual Anthropic client?**

You have two credential options. Requests can authenticate with AWS credentials (IAM, signed with SigV4) or with a Claude Platform on AWS API key. That key is generated in the AWS Console, not the Claude Console; after organization setup, the **Claude Platform on AWS** service page has an **API keys** entry in its sidebar. Keys from a first-party Anthropic organization don't carry over.

As for the client, the Anthropic SDK provides a separate class for this platform, in beta. In Python it's `AnthropicAWS`, in TypeScript `AnthropicAws`, and in C# `AnthropicAwsClient`.